**Q: What does the helper class in the Zoom plugin's Windows video example expose, and how do I construct it?**

The Windows video-rendering example in the Zoom plugin for Claude, in Anthropic's knowledge-work-plugins repository, defines a C++ class named `VideoCanvasManager` for the Zoom Video SDK Canvas API. Its constructor takes a parent window handle (`HWND`) and an `IZoomVideoSDK*`. The public interface is:

```cpp
VideoCanvasManager(HWND parentWindow, IZoomVideoSDK* sdk);
~VideoCanvasManager();

void SubscribeToSelf();
void SubscribeToUser(IZoomVideoSDKUser* user);
void UnsubscribeFromUser(IZoomVideoSDKUser* user);
void UnsubscribeAll();
void UpdateLayout();
```

`SubscribeToSelf()` subscribes to the local user's video. `SubscribeToUser(user)` and `UnsubscribeFromUser(user)` handle remote users. `UnsubscribeAll()` is for cleanup, and the destructor calls it. `UpdateLayout()` handles layout and sets the size of the video windows.